An engineering manager at a logistics company has a team building agents on the Claude Platform. Her developers complain that they spend too much time nudging those agents through long, complicated jobs, and she wants to know whether Anthropic has shipped anything aimed at that problem.

On May 19, 2026, Anthropic announced several updates to Claude Managed Agents. It launched dreaming as a research preview; dreaming extends memory by reviewing past sessions to find patterns and help agents self-improve. Anthropic also made three features available to developers building with Managed Agents: outcomes (an agent works toward a written rubric), multiagent orchestration (a lead agent delegates pieces of a job to specialists), and webhooks. Anthropic said that together these updates make agents more capable at handling complex tasks with minimal steering, which is the complaint her team raised.